Going through his usage on Google Cloud, Kenji found Sonnet requests that he hadn't knowingly made. He had expected little chores like naming a session to go to Haiku.

Claude Code hands background tasks, such as session title generation, to its small/fast model, which is normally a Haiku-class model. Google Cloud's Agent Platform (formerly Vertex AI) is handled differently: Haiku may not be enabled in every project or region, so Claude Code gives these tasks to the default Sonnet model. Selecting a primary model, for example with `--model`, moves them to that model.

To put background tasks on Haiku, Kenji sets `ANTHROPIC_DEFAULT_HAIKU_MODEL` to a model ID that is available in his project:

```bash
export ANTHROPIC_DEFAULT_HAIKU_MODEL='claude-haiku-4-5@20251001'
```